**I've run client reviews for years and always lead with performance. I assume the sample agenda in Anthropic's Claude for Financial Advisors plugin does the same?**

It doesn't. The plugin's fictional Miller sample, which illustrates the review prep document built by the `/pre-meeting` skill, starts with the clients themselves. Its Proposed Agenda is a numbered list for a 45-minute meeting, with a time allotment on every item:

1. How you're both feeling — Casey's work news, the new grandchild (10 min)
2. The quarter, the equity drift, and whether to rebalance (15 min)
3. Roth conversion opportunity (10 min)
4. Open items: umbrella policy, 529 (5 min)
5. Next steps (5 min)

Performance comes second and gets the longest slot. Jordan and Casey Miller are made-up clients, and the details are illustrative.